**Q: Which Claude model first made a real difference for Devin?**

Silas Alberti, SVP of Research at Cognition, traced the first real jump to Claude 3.6 Sonnet in late 2024. In his account, it was the first model that could reliably chain tools and hold a multi-step task. The effect showed up in how much Cognition's own staff used Devin, the company's autonomous AI software engineer: when his team plugged Claude 3.6 Sonnet into Devin, internal usage tripled. Alberti's team trains and tests the models behind Devin and has run nearly every Claude generation since the start.